**To save a maintenance window, could I bundle the new self-hosted Claude Managed Agents release with the Agent Sandbox `v1beta1` migration? The cluster runs an early GKE 1.36 patch, older than 1.36.3-gke.1767000.**

Do them in sequence. On any GKE version before 1.36.3-gke.1767000, finish the self-hosted Claude Managed Agents release upgrade first. Move the sandboxes from `v1alpha1` to `v1beta1` afterward, and only once you're sure that you'll keep the new release.

That order is tied to the GKE version. On 1.36.3-gke.1767000 or later it changes: you upgrade the server chart and then follow your GKE version's migration path instead of the upgrade guide's `helm upgrade` for the sandbox chart.